An IT administrator supporting a legal team gets a ticket: a lawyer expected a draft to appear in a chat channel, but it was saved to her laptop as a file.

This is the documented fallback of Anthropic's Corporate Counsel Plugin (`corporate-legal`, claude-for-legal repository). Several of its features reference Slack, Google Drive, SharePoint, Box, Intralinks or Datasite integrations. The prerequisites in the plugin's README say these require MCP servers, the connectors to those services, configured in the user's environment, and that they are "not bundled with the plugin". Without them, the plugin falls back to file output: drafts are written locally instead of posted to a channel, and tracker files are written to disk instead of read from a connected repository. The administrator configures the servers in `.mcp.json` at the repo or user level. Skills and agents detect what is available at runtime and adjust.